No question appears in "I've been waiting for my package for over two weeks now", yet the sender might simply want to know the status of an order. A ticket router that calls Claude (for instance `claude-haiku-5-5`) might misclassify a message like that, because the need is only suggested. Collecting genuine customer messages of this kind and giving them to Claude together with their underlying intents is the solution. Tickets of this type are known as implicit requests.